**Pointing a sandbox rule at the project folder or the home directory**

To write a rule that follows whichever directory you are working in, give a path relative to the current working directory, for instance `./src`. To refer to something under the user's home without spelling out its location, use `~`, which is expanded to that home directory. A full path like `/home/user/.ssh` also works. These conventions hold on all platforms for the read and write lists in the filesystem configuration of Anthropic Sandbox Runtime, the tool known as srt.

```json
"denyRead": ["~/.ssh"]
```